Someone has to run the setup file that provisions a Google Cloud Storage bucket and a key and grants Anthropic access; that person is a cloud admin, and the file comes from the Claude Console. Connecting that bucket, attaching a key and enabling each workspace fall to an Organization Admin. Safety Cases then go to your own reviewers. Together these people staff the beta Enterprise Frontier Safeguards on Claude Models on Google Cloud (Anthropic managed).